The zero data retention (ZDR) status of streaming thinking summaries is "eligible", with one qualification: restrictions apply to Covered Models. Streaming thinking summaries is the stable Claude API pattern in which a request sets `display` to `"summarized"` in the `thinking` field and the application shows a summary of Claude's thinking as it arrives, followed by the answer. Because of that qualification, eligibility has to be read together with the model in use.